**Surely the beta label on self-hosted workers only applies to the newest models? We run `claude-haiku-4-5-20251001`, which has been around a while.**

The label belongs to the feature, so an older model doesn't remove it. Prebuilt self-hosted workers in Claude Managed Agents are in beta on every model. The Managed Agents API is listed with Beta status for "All models", on both the Claude API and Claude Platform on AWS.

An agent on `claude-haiku-4-5-20251001` uses the same beta workers as an agent on `claude-sonnet-5-6` or `claude-fable-5-2`. In each case the beta header `managed-agents-2026-04-01` is required, and the workers stay a beta feature regardless of which supported model you select.